When the keys that open Claude on a Mac clash with a shortcut in some other application, the fix is to pick different keys. Option + Space is one ready-made replacement for the default double-tap of Option, and a custom keyboard shortcut that other apps don't use is the other route. Either is selected next to **Quick access shortcut**, the control for quick entry in Claude Desktop. Find it under **Settings > Desktop app**; the older layout puts it in **Settings > System**, under **This computer**.